Every night, a script on Tomasz's build server runs Claude Code with no one watching. Some mornings the job is only half done, and he suspects that a command tried to reach a website, was stopped, and had no human around to approve it. He has been guessing at which sites were involved.

Tomasz runs these jobs with `claude -p` and reads its JSON output, and that output has a field for this question: `permission_denials`. Claude Code 2.1.359 (January 5, 2027) extended the field so that it lists each site that the sandbox blocked and that nobody could be asked about. The sandbox is the restricted environment in which Claude Code runs sandboxed commands.

After checking with `claude --version` that the server has the release, he can have his script read `permission_denials` and log the sites it lists.